**Where does a GitHub repo end up on disk in a Managed Agents session, and can I skip the token?**

By default it mounts at `/workspace/<repo-name>`, and an optional `mount_path` changes that. The token can't be skipped: in a `github_repository` entry, both `url` and `authorization_token` are required. The entry goes in the `resources` array of the CreateSession body in Claude Managed Agents (beta, `anthropic-beta: managed-agents-2026-04-01`).

```json
"resources": [
  {
    "type": "github_repository",
    "url": "https://github.com/owner/repo",
    "authorization_token": "ghp_...",
    "mount_path": "/workspace/repo",
    "checkout": { "type": "branch", "name": "main" }
  }
]
```

`checkout` is optional too. It selects a branch as shown, or a commit with `{"type": "commit", "sha": "..."}`. Without it, the session gets the repository's default branch.